**I've built plenty of admin tooling, so I assumed a Bundle's `plugin_ids` would accept whatever I send. Is it really constrained?**

It is. The Claude Tag Bundle rules and limits determine three things: which plugins can be added to a Bundle, the rules for entries in its plugin list, and the limits that apply. A Bundle gives Claude tools in the Slack channels and workspaces it's attached to, and you manage its plugins through the beta Claude Tag API, for Claude Enterprise organizations only.

The API refuses to add a plugin that doesn't meet the conditions for adding plugins. Removal can therefore be hard to reverse: some removed plugins, such as one limited to a group of members, can't be added back through the API. You can, however, send back existing entries that don't load, such as deleted plugins.